After taking over as systems administrator at a software startup, Kofi finds keys to outside services scattered around with no written rules. Nobody knows when they expire, when to replace them, or how to confirm that a retired key has stopped working. He needs a plan that follows a key from storage to shutdown.

That span is the credential lifecycle, a credential being a secret such as a key that grants access to an API. The Claude marketplace plugin API Connections - Automations.app, made by Automations.app, includes the `api-credential-lifecycle` skill for it. The listing says the skill drafts a secure API credential lifecycle plan for encrypted storage, expiration, rotation, disconnect and revocation verification. Rotation means replacing a credential with a new one, and revocation verification confirms that withdrawn access is gone. The stated output is a drafted plan. Kofi installs the plugin with "Add to Claude" on its listing.